**`microsoftAuthBroker: required`**

`microsoftAuthBroker` gained the value `required` in Claude Desktop v1.49585.0 (2026-09-08). Under it, Microsoft 365 sign-in fails when the OS sign-in broker is unavailable, with no browser fallback. The broker is WAM on Windows and the Company Portal SSO extension on macOS. The refresh token therefore stays broker-held, and the connector removes the token cache that an earlier browser sign-in left on disk. Linux has no broker and does not support `required`. Earlier releases read `required` as `disabled`, meaning browser-only sign-in, so deploy it once every device runs v1.49585.0 or later.